A product manager finds a bug and has an idea for fixing it, but he does not work in a code editor. He wants to stay involved from the first report until the change ships.

Alex Devkar, SVP of Engineering and Analytics at Carvana, described that direction for the multiplayer flows, meaning shared team workflows, that Carvana teams were building on Claude Tag, Anthropic's AI agent for Slack. "This evolution is a more collaborative environment where product managers and engineers can move from identifying a bug or proposing an idea to developing and shipping a solution together," he said in Anthropic's case study. He also named what he considers essential: "That work can begin in the tools where teams already collaborate, without every step requiring someone to open a code editor. That's the key in a multiplayer environment."